Accuracy for a bird-sighting description classifier on the Claude API has plateaued, and the hobbyist who built it trusts the answer key because it came from a well-known public dataset. Popularity does not guarantee correct labels. Widely used benchmarks routinely carry meaningful label error, and wrong labels cap measurable accuracy for reasons that have nothing to do with the model.

The eval health check for ground-truth labels, the expected answers that outputs are scored against, is a small manual exercise. Sample ten cases and independently re-derive each expected answer, working from the case's prompt rather than from the stored label. Then compare the two.

If she finds mismatches among the ten, part of the plateau may come from the answer key, since a correct output scored against a wrong label counts as a miss.